**What's the exact wording QuickDesign uses to stop Seedance adding music and captions?**

Two short sentences, placed in the reference-to-video (R2V) prompt:

```
No music score. No subtitles or on-screen text.
```

The QuickDesign skill in the anthropics/claude-plugins-community repository writes them as separate sentences because they cover different scopes. The first has audio scope and suppresses the music bed that Seedance R2V automatically lays under a voiceover. The second has visual scope and suppresses the hallucinated captions that Seedance burns into the picture when a prompt includes quoted speech. The skill's instruction about this pair is "That's it. Don't expand."